An engineering manager, Hannah, keeps one favorite Slack thread with Claude that dates back six weeks. Lately every request there fails the same way, though colleagues who open new threads have no trouble. She has retried five times.

The age of the thread is the likely cause. A Claude Tag thread keeps the skills, plugins, and custom instructions it started with. A thread created weeks ago can therefore fall out of step with the organization's current setup, even though new threads work. Retrying in the same thread will usually keep failing the same way, so a sixth attempt is unlikely to help. Hannah needs a fresh session: she can send `@Claude !restart` in the thread, which starts one with the organization's current configuration, or she can begin a new thread and restate her request.